An answer that is longer than the reference, or uses other terminology, can still pass the end-to-end evaluation in the Claude Cookbook guide "Retrieval augmented generation" (July 2, 2024). One response about the advantages of an approach was more verbose than the reference, yet it covered every core point without contradiction and received `<is_correct>true</is_correct>`. What would fail a response is a contradiction of the Correct Answer or a critical omission. This grading by substance was done by the judge model, Claude 3.5 Sonnet in the recorded run.